**Q: Cloned a team repo, its `.claude/settings.json` turns on a plugin, Claude Code says `not cached at <path>`. Fix?**

Install the plugin yourself at project scope. Open the repository's `.claude/settings.json`, find the plugin's key under `enabledPlugins`, and pass that key to the install command, run from the project in your shell:

```shell
claude plugin install <name>@<marketplace> --scope project
```

A marketplace is a catalog Claude Code installs plugins from. After the install finishes, go back to your Claude Code session and run `/reload-plugins`. The `Plugin "<name>" not cached at <path>` entry then leaves the **Errors** tab of `/plugin`, and the plugin appears under **Installed**. Use this `--scope project` form when the repository's settings are what enable the plugin.